Every time Daniel opens a new AI chat to prepare his evening accounting class, he retypes the same paragraph: his students are working adults, the sessions are short, and he prefers worked problems to lectures. Some nights he forgets half of it, and the material that comes back suits a different audience.

Claude Academy's "AI Fluency for educators" course addresses this habit. Participants learn to build a teaching context document, a reusable write-up that captures three things: their pedagogical values, their constraints, and their student profile. Daniel's preference for worked problems is a pedagogical value, the short sessions are a constraint, and the working adults are his student profile. Because the document is designed to be reused, he can write it once and draw on it again in later AI collaborations instead of rebuilding the description from memory.